"Beta Service" is the status of signing in with Claude. It denotes prerelease software, offered under two sets of terms at once: the developer's agreement with Anthropic, for example the Commercial Terms of Service, and the Service Specific Terms. While the beta lasts, Anthropic can change the feature's endpoints, its parameters and its behavior. Anthropic also warns that the feature might not be suitable for production use.